**I copied `compact-2026-01-12` into both the betas list and the edit type. Shouldn't those strings match?**

They look alike but are spelled differently. For compaction, the beta Claude API feature that summarizes earlier conversation context server-side, the beta flag uses hyphens: `compact-2026-01-12`. The edit type uses an underscore followed by the date with no separators: `compact_20260112`. You need both, on the Python SDK's beta method:

```python
response = client.beta.messages.create(
    betas=["compact-2026-01-12"],
    model="claude-opus-5-6",
    max_tokens=16000,
    messages=messages,
    context_management={"edits": [{"type": "compact_20260112"}]},
)
```

Supported models are Fable / Mythos 5/5.1/5.2, Opus 4.6+ and Sonnet 4.6+. After each call, append the whole `response.content` to `messages` so the returned `compaction` block goes back with later requests.